**Which API status corresponds to "Failed last check"?**

*I expected a `failed` value in `status.type` for our Enterprise Frontier Safeguards S3 bucket and wrote my alert around it. It never fires.*

Check results live in a separate field. For Amazon S3 customer-owned storage with Enterprise Frontier Safeguards (beta), the Admin API adds two fields to `status` when `status.type` is `available`, `active`, or `draining`. The `healthy` field reports whether the bucket passed its latest check, and `last_checked_at` gives the time that check ran.

The Claude Console displays **Failed last check** when `healthy` is `false` on an `available` or `active` bucket, so test that combination in your alert. Use another signal as well, since `healthy` can remain `true` after a bucket stops working.